**Comparison: the two school-mentor entries in AI School by MakeBox**

The Claude marketplace listing for the AI School by MakeBox plugin uses the name `school-mentor` twice. The first use sits in a group with `lesson-navigator`, `mentor-requests` and `project-starter`. The second stands as a separate entry after that group. Their descriptions differ in what they emphasize.

| | First `school-mentor` | Second `school-mentor` |
|---|---|---|
| Stated role | Onboards a learner to the school and guides them along their personal learning path | "Patient AI-school mentor for AI School by MakeBox" |
| When it is meant to be used | Someone wants to learn to work with AI, Codex, Claude, agents, MCP, SaaS or automations | A learner wants a guided session |
| Place in the listing | Grouped with the three other components | Listed on its own |

The first entry is framed around getting started and following a path. Its stated occasion is a person's wish to learn one of the subjects named in the table.

The second entry is framed around a session. According to the listing, a guided session can mean choosing a path, studying a lesson step by step, starting a project, or preparing a question for the human teacher. Three of those activities match the subjects of the plugin's other components: lessons for `lesson-navigator`, projects for `project-starter`, and requests to the teacher for `mentor-requests`.